**My image zoom agent crashed with a TypeError because the tool call had no `y2`. Should I just let it fail?**

Catch the error and report it as the tool result. A tool call from the Claude Messages API can be malformed, for example missing a coordinate when a turn is cut off mid-call. The Claude Cookbook's manual Python zoom loop wraps `handle_zoom`, its function that crops a region from the full-resolution original and magnifies it:

```python
try:
    result = handle_zoom(
        originals[image_index], views[image_index].size, **inputs
    )
except TypeError as e:
    result = [{"type": "text", "text": f"Error: invalid zoom arguments ({e})"}]
```

`originals` holds the original images, `views` holds the pre-resized copies sent to Claude, and `inputs` holds the call's arguments. The error text goes back as the content of an ordinary `tool_result` block, so the model can correct itself and the loop keeps running.